Planning to shut your computer down and keep working with Claude Code from your phone narrows the options in the Claude mobile app to two, cloud sessions and projects, since the app reaches both in the cloud. The option you lose is Remote Control. Because it connects the iOS or Android app to a session on your own machine, it depends on that machine being powered on and running either Claude Code or the Desktop app.